**Q: We process a huge queue of tightly specced tickets each day. Can Claude Fable 5.2 handle that at the bottom effort setting, and what's the catch?**

That workload matches what `low` effort is for. On Claude Fable 5.2, `low` suits well-specified tasks, quick back-and-forth, and high-volume workloads such as intelligent and fast subagents.

The catch shows up when tickets involve agentic, multistep work. Claude Fable 5.2 is more likely to stop early at lower effort levels, ending a turn before the job is done. For agentic work at `low` or `medium`, add system prompt text that tells the model to finish the whole task. Introduce that text in new conversations only, since changing `system` on a resumed one can trigger a 400 error.